The `/comp-analysis` skill in Anthropic's HR plugin takes three kinds of input. Option A is a single-role analysis, for example "What should we pay a Senior Software Engineer in SF?" Option B is uploaded compensation data, either a CSV or pasted comp bands. Option C is equity modeling, illustrated by the request "Model a refresh grant of 10K shares over 4 years at a $50 stock price."